**Case study: a nightly agent that tests a storefront**

A two-person team wanted an agent to click through their demo shop each night and report broken pages. Their infrastructure was on Google Cloud, so they evaluated Claude Models on Google Cloud (Google managed), part of Agent Platform.

**Tools.** The team matched each job to a tool that the offering supports under tool use. The browser use tool suited the storefront, and the computer use tool suited a desktop admin app. The Bash tool and text editor tool covered running and patching test scripts, the memory tool covered notes, and the web search tool covered looking up unfamiliar error messages.

**Endpoint.** Nothing tied the test traffic to a geography, and the team cared most about availability. That describes the global endpoint, which is the recommended one: region value `"global"`, host `aiplatform.googleapis.com`, and routing to whichever region has capacity available. It also spared them the extra 10 percent that multi-region and regional endpoints cost on Claude 4.5 and later models.

```python
from anthropic import AnthropicVertex

client = AnthropicVertex(project_id="MY_PROJECT_ID", region="global")
```

**Model shortlist.** They began with the Haiku family, where the choices are Claude Haiku 5.5 (`claude-haiku-5-5`) and Claude Haiku 4.5 (`claude-haiku-4-5@20251001`). One developer nearly struck Haiku 4.5 from the list, since the other IDs with an `@` date belong to deprecated models. Haiku 4.5 is the single exception and isn't marked deprecated.

**Last check.** Regions differ in which Claude models they offer, so the team searched "Claude" in Model Garden. Google Cloud's "Anthropic Claude models on Agent Platform" page would have served the same purpose.